Skipping Claude's introductory remarks and going straight to the structured content is possible when the developer starts the `Assistant` turn with the target format, for example an opening tag:

```xml
<report>
```

On Claude Platform this technique is called prefilling, and it both removes the friendly preamble and holds the response to the chosen structure. Check the model first, because the technique is unsupported on Claude Mythos Preview and on Claude 4.6 and every later model.